**`AgentOutput` in `tool_use_result` (TypeScript Agent SDK)**

`AgentOutput` is the value of `tool_use_result`, the structured output field on `SDKUserMessage`, for the `Agent` tool. Render from it rather than parsing the `tool_result` text. In a `completed` result, `content` holds the subagent's report. The exception is a subagent whose report goes through a `SubagentHandback` tool call: `content` then holds only a short note about that hand-back. In auto mode on Claude Code v2.1.271 or later, each subagent with a `completed` result reports this way unless it is a fork, and the report reaches Claude as a separate message from the subagent.